**How am I supposed to mock the API when writing tests for anthropic-sdk-python?**

Mock at the HTTP layer. The CLAUDE.md contributor guide in anthropics/anthropic-sdk-python, the repository of the Anthropic SDK for Python, says tests should go through the public API. You call the SDK the way a user would, and you replace the network with either `respx` or an `httpx2.MockTransport`. The v1 line of the SDK is built on `httpx2`, which is where `MockTransport` comes from.

Assertions then target what goes over the wire: the request the SDK sends and its headers. The guide wants tests that fail when that wire behaviour breaks, and a test written against the outgoing request does so.